**Will a canceled connector request restart by itself?**

*Q: Edited OAuth app, app went into review, connector request canceled. Auto-resumes afterward?*

A: It doesn't resume. You have to request the connector review again yourself, and the time to do it is after the app's review ends. This applies to sign-up from your connector, the Sign in with Claude beta feature that shows the **Continue with Claude** dialog box to people who add your connector in Claude. When a change to the OAuth app starts an app review, the open connector request is canceled, and its connectors return to **Test link only** or **Not approved**. Once Anthropic finishes reviewing the app, make a new review request for those connectors.